Step 4 of the runbook in anthropics/single-agent-loop-kit, calling a subagent as a tool, asks that the main agent check the conclusion against data. In the as-tool example run of the support-desk example, made on 2026-10-09 with `KIT_MODEL=claude-opus-5`, the main agent could not do so. That agent was the router, which has no data tools, so all it had was the evidence list inside the `diagnostics` result.